Three kinds of turn can share one collection when C# code talks to the Claude Messages API: what the user said, what Claude answered, and a system instruction added along the way. For a second round with a fresh instruction, the order is reply, question, instruction. The Anthropic C# SDK types the collection as `List<MessageParam>`.

```csharp
List<MessageParam> messages = [new UserMessageParam { Content = "Review process() in utils.py." }];
var first = await client.Messages.Create(new MessageCreateParams
{
    Model = "claude-opus-5-6", MaxTokens = 1024, System = "You are a code reviewer.", Messages = messages,
});

messages.Add(new AssistantMessageParam { Content = first.Content.Select(b => new ContentBlockParam(b.Json)).ToList() });
messages.Add(new UserMessageParam { Content = "Now review the calling code." });
messages.Add(new SystemMessageParam { Content = "From now on, include type annotations." });
```